**Q: My backend needs to watch meeting activity across our whole Zoom account and react on the server. Am I right that the Zoom plugin points me to webhooks for that?**

That's right. In the guide "Retrieve Meeting Details and Subscribe to Events" from the partner-built Zoom plugin for Claude, Pattern 1 is server-side webhooks, meaning Zoom delivers events to your server as HTTP requests. The guide lists its uses as account-level event monitoring and backend processing, which matches your case. Two of the plugin's skills are involved, in the order `zoom-rest-api` → `webhooks`: the first retrieves the meeting details and the second handles the incoming events.